Asking who sends the request separates two things that share the word "webhook". When an outside service such as GitHub calls your server and your code responds by starting a Claude Managed Agents session with `sessions.create()`, Anthropic defines no wire format for that inbound call, and the handler is regular code in your application. When Anthropic is the sender, reporting a change in session or vault state to your endpoint, the request is a Managed Agents webhook.